A runner made with `NewToolRunner` (under `client.Beta.Sessions.Events` in the Go SDK) is a companion to a Claude Managed Agents event loop, not a substitute for one. It sends no tool confirmations and does not show the agent's messages. The application runs its own event-following function alongside it. That function retains its `ask` branch, which answers a paused tool call with allow or deny, while the runner executes the tool. In the branch below, `current` is the streamed event and `approve` is a function you write.

```go
if current.EvaluatedPermission == anthropic.BetaManagedAgentsAgentEvaluatedPermissionAsk {
    result := anthropic.BetaManagedAgentsUserToolConfirmationEventParamsResultDeny
    if approve(current) {
        result = anthropic.BetaManagedAgentsUserToolConfirmationEventParamsResultAllow
    }
    if _, err := client.Beta.Sessions.Events.Send(ctx, session.ID, anthropic.BetaSessionEventSendParams{
        Events: []anthropic.BetaManagedAgentsEventParamsUnion{{
            OfUserToolConfirmation: &anthropic.BetaManagedAgentsUserToolConfirmationEventParams{
                ToolUseID: current.ID,
                Result:    result,
            },
        }},
    }); err != nil {
        panic(err)
    }
}
```